Settings from a locally configured bootstrap URL that need user approval became all or nothing in Claude Desktop v1.32352.0 (2026-08-17), for third-party (3P) deployments. Nothing took effect until the user chose Allow. Choosing Quit closed the app, which asked again at the next launch. The change covered bootstrap URLs configured locally, not those set by device management.